One admin permission on Claude Enterprise plans allows its holders to widen their own access. They can rewrite their own custom role's definition, create or edit any other groups and roles, and switch on Owner access, a beta permission carrying all the admin permissions of an Owner. For that reason, keep it limited to security and IT administrators you trust. The setting to watch on a role's Permissions tab is Identity & Access at the "Can manage" level.